# Troubleshooting Claude Code mod drawings

These entries cover mods, the Claude Code plugins whose JavaScript `ui.render` hooks return element trees for parts of the interface.

**The pane never shows, or my content appears in another mod's pane.** A pane exists only after the mod calls `$.ui.open` with an `id` of its choosing, such as `$.ui.open({ id: 'hello-tabs' })`. The drawing hook needs the filter `{ component: 'Pane' }` and a check that `e.requestId` equals that `id`. Without the check, the hook answers for other mods' panes too.

```javascript
if (e.requestId !== 'hello-tabs') return next(e)
```

**Other mods vanish from the band when mine draws.** The band is the strip directly over the prompt input, drawn through `{ component: 'AbovePrompt' }`. From Claude Code v2.1.323, each drawing mod owns a row, the rows stack downward from the top in mod run order, and returning `next(e)` draws nothing. Before v2.1.323, one drawing was shared by all mods, and your tree replaced the output of mods that ran after yours. To support those releases as well, include the result of `await next(e)` among the children of a `Box` that stays valid. That child doesn't draw other mods' rows on v2.1.323 or later.

**My additions to the question dialog are ignored.** `AskUserQuestion` is the dialog Claude opens to ask the user something, and no `ui.render` hook can replace it. The returned tree must contain the reference from `next(e)` exactly once, with the mod's elements above it. For any other tree, Claude Code draws its own dialog.

**An old counter value returns after a restart.** Values in `$.store` persist between sessions on the machine. Resetting the variable alone leaves the saved copy in place, so call `$.store.delete('count')` for a value stored under `count`.